**Worked example: compacting a website-building session**

A developer is using the Python SDK and Claude Opus 5.6 for a long coding conversation on the Claude Messages API, and wants older context summarized automatically. The feature for this is threshold compaction, which is in beta. A first version sets only the trigger:

```python
response = client.beta.messages.create(
    betas=["compact-2026-01-12"],
    model="claude-opus-5-6",
    max_tokens=16000,
    messages=messages,
    context_management={
        "edits": [
            {
                "type": "compact_20260112",
                "trigger": {"type": "input_tokens", "value": 150000},
            }
        ]
    },
)
```

Here compaction starts at 150,000 input tokens, the same point it would use with `trigger` omitted. Compacting sooner is possible, for instance at 100,000. A value of 30,000 is not allowed, because the floor is 50,000.

Next, the developer wants code details favored in the summary and also wants to add the latest messages back in afterward. The edit grows by two keys:

```python
{
    "type": "compact_20260112",
    "trigger": {"type": "input_tokens", "value": 100000},
    "instructions": "Focus on preserving code snippets, variable names, and technical decisions.",
    "pause_after_compaction": True,
}
```

That one sentence is now the whole summarization prompt, as the default is no longer used. On Claude Opus 5.6, the change also means that the summary is drawn from the visible conversation, without details that exist only in earlier thinking blocks. A production prompt for this model should also repeat the default's directions on values that the system prompt says not to reveal.

When the threshold is reached, the API generates the summary and stops. The message it returns has the stop reason `compaction` and a single piece of content, the `compaction` block. The developer appends it, adds the recent messages to preserve, and sends the next request so that the response continues.